Enterprise Frontier Safeguards (EFS) should be used in a new organization when your company has both a Business Associate Agreement (BAA) with Anthropic and Legacy Zero Data Retention (ZDR). In that situation, don't confirm that your current organization is free of protected health information (PHI). The instruction covers both channels for such a confirmation: the Verification Portal and your account team. It applies when preparing to offer EFS to customers, which is in beta.